An associate general counsel at a media company wants to reuse an old separation template with a broad waiver and a promise to stay silent about the employer. She asks what might limit it. Beyond the federal rules for employees 40 or over, the termination-review skill in Anthropic's employment-legal plugin (claude-for-legal repository) has Claude consider three further kinds of limits on a release. First come state-specific waiver restrictions: some states limit what can be released or require specific language. Second are federal or state restrictions on non-disclosure or non-disparagement clauses that relate to sexual harassment, discrimination or other protected categories. Third are separation-agreement rules on activity protected by the NLRA (National Labor Relations Act). State-law release rules and clause restrictions that apply are listed under the severance and release heading of the skill's default memo.